At a logistics firm, the help desk lead Marcus sees that developers' copies of Claude Code have stayed on one version for weeks. They used to update by themselves, and nobody remembers changing an update setting. The timing matches the day the developers signed in to the organization from their terminals.

The switch to check is **Block nonessential telemetry**, on the **Telemetry & updates** page under **Organization settings > Desktop 3P** in the Enterprise Admin Console. If it is on, Claude Code turns off its automatic updates. The firm turned it on earlier for Claude Desktop, and Claude Code follows the same saved value for developers who are signed in to the organization.

Marcus passes this to the console's admin, who weighs the switch knowing both effects. While it stays on, signed-in developers don't get automatic Claude Code updates, and their own settings files can't override the console.